**Q: Web search in Chat on Claude Desktop 3P: separate setup?**

A: Chat doesn't have its own set of search options. In Claude Desktop on third-party (3P), web search in a Chat conversation offers the same options as tasks and Code sessions. For approvals, Chat follows the same rules as tasks. Whether search works depends on your inference provider (the provider your conversations run against) or on a search server that has been configured. So if Claude can't search the web in a Chat conversation, the provider and the configured search server are the places to check, because Chat's search depends on one or the other.